Beatriz, a help desk technician at a telecom company, gets a ticket from a developer who isn't sure the new proxy policy ever took effect in his local Code tab sessions. She wants proof one way or the other instead of guessing from symptoms.

Claude Desktop's logs show whether it read proxy variables from Claude Code's managed settings. Beatriz obtains a zip file of Desktop's logs, opens `main.log`, and searches for this text:

```
env from Claude Code managed settings
```

The matching line lists the names of the variables after the word `set`, so she can see whether, for example, `NO_PROXY` is among them. If no such line exists, she has two things to check: Desktop's version, which must be v1.44121.0 or later, and whether the policy reached the computer.